Diego maintains the booking screens of a travel site. A recent style change shifted a button out of place, and a customer using only a keyboard could not finish a form. He asks what kinds of checks would suit the part of the product that people see and click.

The testing-strategy skill, part of Anthropic's Engineering plugin, has a recommendation for frontend code with four items: component tests, interaction tests, visual regression and accessibility. Component tests examine individual pieces of the interface, and interaction tests examine what happens when someone uses them. Visual regression testing looks for unintended changes in appearance, such as Diego's misplaced button. Accessibility testing relates to problems like the keyboard user's blocked form. Diego can trigger the skill by asking Claude for a "test plan" for the booking screens.